Claude Mythos 5.2 (`claude-mythos-5-2`) is the same model as Claude Fable 5.2. Capabilities, limits, per-token pricing and API behavior all match, including the history-editing check that is enforced for every account. The difference is access: Claude Mythos 5.2 is available only to organizations verified through Anthropic's verification programs, such as the Cyber Verification Program. An organization without that access should use `claude-fable-5-2`.